**When to use fine-grained tool calling**

Fine-grained tool calling in the Claude API disables JSON validation so that streamed tool arguments arrive without buffering. It is worth considering when:

- users need to see real-time progress on tool argument generation
- partial tool results should be processed as quickly as possible
- the buffering delays of default streaming harm the user experience
- the developer is comfortable implementing robust JSON error handling

The last point matters because invalid JSON can reach the application once validation is off.